An architect bills one property developer for several separate building jobs. In a ranking of her biggest clients, the developer appears twice with an identical amount, and her practice looks more dependent on that client than it is.

The report-builder skill in Anthropic's small-business plugin explains the cause. The QuickBooks sales-by-customer summary returns two rows for any customer that has sub-customers or jobs underneath it: a summary row for the parent, and a separate total row for the same parent. Both rows carry the same figure, and the report's own top-customer list contains both.

Read naively, the data ranks the customer once under its own name and once as "Total for" that name. It also overstates every concentration figure computed from it. The skill's remedy is to drop the total rows before calculating anything.